# Review: A Teammate's Setup Commands for a New Workshop Breakout

A participant in Anthropic's Agent SDK workshop (the `anthropics/agent-sdk-workshop` repository) drafted these commands to create a breakout, meaning an agent exercise with its own folder under `02-breakouts/`:

```bash
cp -r extend/_template extend/my-agent
./workshop breakout agent
```

**Comment 1: the destination is wrong.** Copying from `extend/_template` is right, since that directory is the starter for new breakouts. The copy belongs in `02-breakouts/` under a new name, so the destination should be `02-breakouts/my-agent`.

**Comment 2: two steps are missing.** The draft jumps from copying to running. In between, edit `config.py` in the new folder, which is the Python file where the tools are chosen and the prompt is written. Then place some JSON in the breakout's `data/` folder.

**Comment 3: the name does not match.** The run command has the form `./workshop breakout <name>`, and the name corresponds to the folder in `02-breakouts/`. A folder called `my-agent` is run as `my-agent`, not `agent`.

With all three comments addressed, the draft becomes the workshop's own quick start, which takes about 5 minutes:

```bash
cp -r extend/_template 02-breakouts/my-agent
# Edit 02-breakouts/my-agent/config.py — pick tools, write a prompt
# Drop some JSON in 02-breakouts/my-agent/data/
./workshop breakout my-agent
```

The order is copy, configure, add data, and run, and the same name, `my-agent`, appears on all four lines.